**Q: I'm new to this and see three choices for `model` in a Claude Code slash command. Which one suits which kind of job?**

The `model` frontmatter field picks the Claude model that executes the command. The frontmatter reference in Anthropic's plugin-dev plugin recommends matching it to the task.

It suggests `haiku` for simple, formulaic, low-complexity or frequently invoked commands, and where fast execution is needed:

```yaml
---
description: Format code file
model: haiku
---
```

For standard commands that need balanced speed and quality, it suggests `sonnet`:

```yaml
---
description: Review code changes
model: sonnet
---
```

Complex analysis, architectural decisions, deep code understanding and critical tasks call for `opus`:

```yaml
---
description: Analyze system architecture
model: opus
---
```